Two screens disagree. A publisher's internal staff directory, fed by the Claude Enterprise Admin API, shows one name for a role, while an administrator looking at claude.ai sees a different label for it. The directory's developer uses that name as the primary key in his database and suspects a bug.

The mismatch is expected for some roles. A custom role's name is read from its `display_name` field, but when Anthropic provisioned the role, `display_name` can differ from the label claude.ai shows. Anthropic might also change the name, which would break any table keyed on it.

The lasting reference is the role's `id`. He keys the table on `id` and treats `display_name` as text to show. In Python, with an Enterprise Admin API key that has `read:members`:

```python
client = anthropic.Anthropic()

names = {
    role.id: role.display_name
    for role in client.beta.organization.rbac_roles.list(limit=20)
}
```